**Seeing where an organization's Plugins live**

Plugins live in plugin marketplaces, some of which are the organization's own while others are personal to individual members. A single Claude API request covers both kinds and orders the marketplaces with the newest at the top:

```http
GET /v1/organizations/plugin_marketplaces
```

In the beta API reference, the endpoint that returns this listing is called List Plugin Marketplaces.